Halfway through untangling a budget spreadsheet, a formula-debugging agent needs its history trimmed. It runs on a Claude model with preserved thinking and sends thinking blocks back. The developer wants the last few turns left exactly as written, including the thinking that came with them.

Those are two separate requirements when compacting, that is, replacing older turns with a summary. Verbatim recent turns are possible with all three approaches on the Claude API: compaction on demand has an option for it, compaction at a token threshold does it by pausing after compaction so the turns can be reinserted, and a self-built summarizer can keep them too. Keeping the thinking narrows the choice to compaction on demand (beta), and only under its specific preserved-thinking conditions. With the threshold kind (also beta), the thinking must be stripped or dropped; with a self-built summarizer, it fails the prefix check.